Leila started a database migration with Claude Code, and partway through the conversation moved to the background, where the work carried on. The next morning she resumed what looked like the right conversation and found that it stopped short of the latest steps. She had opened the old copy, and she wondered where the rest had gone.

Claude Code 2.1.359, dated January 5, 2027, improved resuming in exactly this situation. When you resume a conversation that moved to the background, the old copy says that it moved and shows the command that opens the newer one. Leila doesn't have to hunt through her sessions or guess which is current: she reads the notice in the old copy and runs the command displayed there to reach the newer conversation.